Five Claude system cards, which are Anthropic's detailed documents about its models, carry two model names in the title and cover both models:

- Claude Opus 5.6 and Sonnet 5.6 System Card
- Claude Fable 5.2 and Mythos 5.2 System Card
- Claude Fable 5.1 and Mythos 5.1 System Card
- Claude Fable 5 and Mythos 5 System Card
- Claude Haiku 3.5 and Sonnet 3.5 System Card

In every one of these titles, both models have the same version number.